**Briefing: sales, deals and urgent signals in business-pulse**

**Subject.** business-pulse is the one-page snapshot skill in Anthropic's small-business plugin. Its page spans cash position from the ledger (MYOB, NetSuite, QuickBooks, Xero or Zoho Books), sales trend (PayPal, Square, Stripe), pipeline movement (HubSpot), this week's commitments (Calendar) and a watch list of urgent items (Gmail or Microsoft 365, Slack). This briefing covers what the skill tells Claude to read about sales, deals, schedule and messages.

**Payments.** PayPal or Square provides 7-day settlements, the sales trend and failed or pending transactions. Stripe, if connected, provides settlements, sales trend, failed payments and any new disputes. A fresh dispute is sent directly to the watch list.

**Commerce.** A connected Shopify account contributes orders, revenue, sales trend and fulfillment issues, so that a commerce business sees its actual day. Square, if connected, is also checked for fulfillment issues.

**Deals and signatures.** From HubSpot the skill takes the pipeline by stage, deals that moved or closed, deals gone cold and new leads. DocuSign, if connected, shows envelopes sitting unsigned, which are flagged once they are more than a few days old.

**Schedule.** Google Calendar yields key meetings, deadlines and events for this week and the next 7 days.

**Customer signals.** Gmail or Microsoft 365 is scanned for threads flagged urgent, customer complaints and time-sensitive requests. Open tickets and escalations come from Zoho Desk when it is connected.

**Internal signals.** Slack or Teams supplies urgent internal signals and threads needing the owner's attention. RingEx Chat, if connected, serves the same purpose for RingEx shops.